**CircleCI connector: run and workflow tools**

The CircleCI connector on the Claude marketplace links Claude to a user's CI/CD pipelines, and seven of its listed tools concern runs and workflows:

```
list_runs
get_run
list_run_workflows
get_workflow
list_workflow_jobs
cancel_workflow
rerun_workflow
```

Three of the names begin with `list_` and two with `get_`. The remaining two, `cancel_workflow` and `rerun_workflow`, are named for actions taken on a workflow.